**Q: To localize web search results in `anthropic_beta_agent`, I have to supply latitude and longitude, don't I?**

No, the schema has no coordinate fields. The Anthropic Terraform provider's `anthropic_beta_agent` resource uses `tools.agent_toolset_20260401.configs.web_search.user_location`, which gives an approximate user location for localizing search results. It has four string fields, all optional. `city` is a city name, and `region` is a region or state name. `country` is a two-letter ISO 3166-1 country code in uppercase. `timezone` is an IANA timezone identifier such as "America/Los_Angeles".

```terraform
user_location = {
  city     = "Los Angeles"
  region   = "California"
  country  = "US"
  timezone = "America/Los_Angeles"
}
```